**What exactly happens on disk when I give `/discord:configure` my bot token? I have other keys in that `.env` file.**

Your other keys are preserved. The skill, part of the Discord plugin for Claude Code, has Claude treat the argument as the token and trim whitespace from it, then create the directory:

```bash
mkdir -p ~/.claude/channels/discord
```

Claude reads the existing `.env` if there is one, updates or adds the `DISCORD_BOT_TOKEN=` line with no quotes around the value, and writes the file back. Because the token is a credential, the next step restricts permissions:

```bash
chmod 600 ~/.claude/channels/discord/.env
```

Finally, Claude confirms the save and shows the same status report you get from running `/discord:configure` with no arguments.